Keeping auto mode's safety checks on Claude Code's own classifier requests, instead of on the server, stops being possible through an environment variable on February 16, 2027, at 18:00 UTC. From then on, v2.1.345 and later send no classifier requests of their own on any provider when `CLAUDE_CODE_AUTO_MODE_SERVER=0` is set. In every session other than a cloud session, the `0` is disregarded and the server is asked to review each action needing a check. Someone who wants most actions to skip those checks should switch to the Manual or Accept edits permission mode.